A freelance developer has spent two days reading forum threads. She is building something that should appear inside the Zoom client, but half the answers she finds describe hosting a meeting on a website, and the advice keeps contradicting itself.

Her confusion is common enough to have its own page. The partner-built Zoom plugin in Anthropic's knowledge-work-plugins GitHub repository contains a Zoom Apps SDK skill, `zoom-apps-sdk`, and that skill includes a concept page titled "Zoom Apps vs Meeting SDK (Common Confusion)". It reports a pattern seen in forums: developers try to use Meeting SDK concepts inside Zoom Apps, or vice versa.

The two serve different goals. Zoom Apps are web apps that run inside the Zoom client. The Meeting SDK embeds the Zoom meeting experience in a developer's own app, outside the client. Her project belongs to the first kind.